Omar coaches a running club and imagines an app that pulls live weather from an outside service and keeps each runner's training log from week to week. Before building it in the Claude app, he checks whether anything would stand in the way.

Anthropic's July 25, 2025 article on Claude-powered artifacts, apps that interact with Claude through an API, listed three current limitations: "No external API calls (yet)," "No persistent storage," and "Limited to a text-based completion API."

Under those limits, two parts of Omar's plan would not fit. Fetching weather from another service is an external API call, and keeping logs over weeks needs persistent storage. An app that takes what a runner types and returns written advice would suit the text-based completion API.